# Choosing what a plugin eval grader looks at

In Claude Code plugin evals (`claude plugin eval`, v2.1.269 or later), a grader is a pass/fail check on a run. Two grader types let you choose their input: a `regex` grader through `target`, and an `llm` grader, where a judge model applies a rubric, through `focus`. The same five values work for both keys.

| You want to check | Value |
| :- | :- |
| The final reply | `last_message` |
| What happened during the session | `trace` |
| Which new paths exist | `files` |
| What one file contains | `{ source: file, path: <path> }` |
| How Claude called a mocked MCP tool | `mock_calls` |

**Pick `last_message`** when the answer text is the product. It is the default, so omitting the key selects it.

**Pick `trace`** for behavior along the way. It presents the session as JSON with one message per line. For a long session prefer `regex`, which reads every message, because an `llm` judge receives only the first 12 and the last 12. Quotes and newlines are JSON-escaped, so patterns must match `\"` where the original text had `"`.

**Pick `files`** only to learn what Claude created. It is a list of paths without contents, and it omits files that a scaffold script created or that Claude only modified.

**Pick the `source: file` form** to grade the plugin's output. It exposes one workspace file as it stands after the run. An `llm` judge views PNG, JPEG, GIF, and WebP files as images and refuses other binaries such as `.pptx` or PDF. Render those to an image or write them out as text, then grade that file.

**Pick `mock_calls`** to see each call to a mocked MCP tool, along with its input and the answer the mock returned.